**Claude for Office (Microsoft Entra application)**

Claude for Office is the single multi-tenant application that Anthropic publishes in Microsoft Entra ID for the Claude for M365 add-ins. Both the Microsoft Graph admin consent link and Nested App Authentication, where the Office host brokers a Graph token into the add-in, use it. Admins reviewing the consent prompt, or the enterprise application it creates in their tenant, should confirm these values:

| Field | Value |
| - | - |
| Display name | Claude for Office |
| Application (client) ID | `c2995f31-11e7-4882-b7a7-ef9def0a0266` |
| Publisher | Anthropic, PBC (verified publisher) |
| Supported account types | Accounts in any organizational directory |